To send a first result for a tool call and follow it with more results in later `user` messages, a request to the Claude API's beta Messages endpoint has to leave the call open. Three conditions apply: the tool is a custom tool defined in the request, the model called it directly (calls made from code execution do not qualify), and the request declares the `wait_20261101` tool. The setting that holds the call open is the value `"running"` in the `status` field of the `tool_result` block, which then cannot also carry `is_error`.

```json
{"type": "tool_result", "tool_use_id": "export-5", "status": "running"}
```